A teacher waiting for tiered materials sees everything Claude writes, even the lines next to tool calls. For that reason one Claude for Teachers skill bans technical vocabulary there: no file names, no tool names, no "artboards", "rendering" or "JSON". Claude may stay silent or refer to the differentiation plan and three tier documents, calling them "pages" or "your documents" unless it is on the Word path, where "Word document" is permitted. If something breaks, the message is that the documents couldn't be made. These rules are part of `k12-lesson-differentiation`.